The head of sales at a solar installer has ten minutes before a call and no patience for a clause-by-clause document. What he wants from the legal team is the big picture of a pending customer agreement.

Step 7 of the `/review-contract` skill, the Business Impact Summary, is built for that view. The skill ships in the Legal plugin of Anthropic's knowledge-work-plugins repository and reviews contracts against an organization's negotiation playbook. In this step Claude is told to cover four things. The overall risk assessment is a high-level view of the contract's risk profile. The top 3 issues are the most important items to address. The negotiation strategy is the recommended approach, including which issues to lead with and what to concede. Timeline considerations are any urgency factors affecting the negotiation approach. The summary is not legal advice, and qualified legal counsel should review it before it informs legal decisions.